Kenji does IT work for a small wholesale business. The bookkeeper has asked to connect the company's bill-paying account to Claude, and Kenji wants the exact names of the tools that come with the connection so he can add them to his software inventory.

The Melio plugin for Claude provides eleven tools, as listed on its Claude marketplace page:

```
melio_ap_query
melio_ap_show
melio_bills_manage
melio_bills_upload
melio_delivery_methods_manage
melio_knowledge_base
melio_organizations
melio_payments_pay
melio_payments_pay_batch
melio_payments_review
melio_vendors_manage
```

Every name starts with the prefix `melio_`. Three begin with `melio_payments_`, two with `melio_bills_`, and two with `melio_ap_`. The other four are `melio_delivery_methods_manage`, `melio_knowledge_base`, `melio_organizations` and `melio_vendors_manage`. Kenji can copy all eleven into his inventory under the Melio plugin.